While building the settings screen for a marketing-automation tool, a developer plans a "show my saved key" button. He expects to fetch the stored secret from the API and display it, but the responses never contain the value.

That is the intended behavior of vault credentials in Claude Managed Agents (beta). A vault collects one end user's credentials for third-party services, and the secret values supplied to it are treated as sensitive, write-only fields. Five fields work this way: `token`, `access_token`, `refresh_token`, `client_secret` and `secret_value`. He can send them when adding a credential, but no API response returns them. The reveal button therefore can't be powered by the vault. The secrets remain usable by sessions that reference the vault, without being readable through the API.